**What a gateway must do so that users see their limits**

To let Claude Desktop users view their limits, most LLM gateways have work to do: they must answer the app's usage request, `GET /api/oauth/usage` under the gateway's base URL, with that user's limits. One kind of gateway is exempt from this step. Once it sets a spend limit, nothing more has to be configured on a Claude apps gateway.